The `earnings-preview-single` skill of the partner-built S&P Global plugin, found in Anthropic's anthropics/financial-services repository, closes its Phase 4 research with a query for sector context. Claude runs this Kensho Grounding `search`, with the company's industry or sector filled in:

```
[company industry/sector] sector outlook trends
```

The items to record from the results are sector-level tailwinds and headwinds, macro data and competitive dynamics.